A run's success status for a scheduled deployment (an agent started at set times) on a self-hosted Claude Managed Agents server records one thing: the session started. A model call may fail after that point and the run still counts as successful. Read the session history to learn whether the agent completed its task. When a deployment no longer starts sessions at all, list the runs that have errors, using the server API key.